**The `providers/` folder in Claude for Financial Advisors**

`${CLAUDE_PLUGIN_ROOT}/providers/` is the directory where Anthropic's Claude for Financial Advisors plugin keeps provider files for individual systems, where it has them. The plugin's portfolio-rebalance-review skill tells Claude to list this directory before making its first call to any system that it reads itself. If a folder there is named for that system, Claude reads every file inside it and follows that guidance for the whole read.